The ap-processor skill in Anthropic's small-business plugin tells Claude to sort vendor-bill exceptions into three buckets before presenting them. The owner decides coding questions, whether to accept a price increase, and whether to short-pay. The vendor must answer for quantity shorts, missing invoices, and charges for undelivered goods. The bookkeeper handles prior-period corrections and anything already closed.